An admin credential from last year still sits in the vault of a recipe-planning startup, and its developer hopes to reuse it for reading the activity of their standalone Claude Console organization. The Compliance API toggle was turned on only this morning.

The old key won't do. A Console Admin API key (`sk-ant-admin01-...`) gets its Compliance API scopes, or permissions, at creation and never gains more. What it reaches depends on when it was made:

- The Activity Feed, with `read:compliance_activities`: the key must be created while the Compliance API is on for the organization.
- Safety Cases and Safety Notices: the key must be created while the Safety Cases API is available to the organization.

An organization admin therefore creates a new key on the Admin keys page (platform.claude.com/keys/admin-keys) in the Claude Console, now that the Compliance API is on.